After six weeks of diligence on a logistics company, a private-equity associate has interview notes, a financial model, and a term sheet scattered across folders. He wants them pulled into one organized document for the people who approve the firm's deals, known as the investment committee, or IC.

The `ic-memo` command in the private-equity plugin of Anthropic's anthropics/financial-services repository is built for this. The command file gives Claude one core instruction:

```
Load the `ic-memo` skill and draft a structured IC memo synthesizing due diligence findings, financial analysis, and deal terms.
```

The command itself is short because it points Claude to a skill of the same name, `ic-memo`. The three inputs it names match what the associate has gathered: diligence findings, financial analysis, and deal terms. The repository treats the resulting memo as a draft for a qualified professional to review.